# How the Zoom plugin checked its Scribe guidance

The Zoom plugin is a partner-built Claude plugin for planning, building and debugging Zoom integrations, kept in the anthropics/knowledge-work-plugins repository on GitHub. Among its skills is one for Zoom Scribe, and that skill carries a reference titled "Samples Validation". The reference records the materials it was validated against and what each of them can be trusted for.

Four kinds of material were used:

- the official sample repository, https://github.com/zoom/scribe-quickstart/
- the official docs pages under `docs/ai-services/`
- the AI Services OpenAPI inventory at `api-hub/ai-services/methods/endpoints.json`
- two Zoom blog posts, `introducing-zoom-ai-services` and `voice-insights-modernize-customer-support-with-scribe`

The quickstart supplies confirmation of how an implementation can be built. Per the validation, it shows that a Node/Express proxy architecture, in which your own Node server built with Express makes the Scribe calls on a client's behalf, is a valid implementation model. It also confirms the mechanics of webhook verification: the check relies on two headers, `x-zm-signature` and `x-zm-request-timestamp`, and uses HMAC-SHA256, a keyed hash, with a `sha256=` prefix.

The blog posts carry less weight. The Samples Validation reference considers them useful for scenario framing but does not accept them as authoritative documentation of the API surface. When a developer has to decide which endpoint to call or what shape a request takes, the reference says to anchor that decision to the AI Services docs and the API Hub inventory, and to disregard the blog wording for that purpose.